Business verification on Claude is completed by a person acting on behalf of an organization. That person needs identifying information about the organization: its legal name, address, and business registration number. They also need a valid government-issued photo ID as a physical document in hand, and a phone with a camera, since a live selfie may be requested.